# Which time statement does a Claude for Manufacturing page need?

The artifact style guide of the Claude for Manufacturing plugin (`shared/artifact-style.md` in anthropics/claude-plugins-official) asks for different time statements on different kinds of HTML page. These questions settle which ones apply.

**Is it an ordinary artifact?** Use the standard header: plant or site name, the page's job in one line, and a single "Generated" time, as in `Fairview Plant · Generated Sep 8, 2026 06:12`. Leave out any hero or illustration, and name areas and shifts in the plant's vocabulary from the config profile that the `onboarding` skill captures.

**Is it a live dashboard published in this run?** Replace the "Generated" line with two clocks. "Updated" says when this version was published, and "data as of" says how fresh the underlying data is. The two times differ, and a reader needs both to tell whether a stale number is the fault of the run or of the export.

```html
<p class="meta">Fairview Plant · Updated Sep 1, 2026 04:12 · data as of Sep 1, 2026 03:52</p>
```

**Is the same dashboard page offered in the conversation instead?** Then "Updated" does not appear, because that word is printed only on a page published in that run. The line reads *Generated [timestamp] · data as of [timestamp]*, per `live-dashboard.md`.

**Does the page rest on export-sourced data?** Open it with the freshness banner, ahead of the numbers, per `absent-is-not-zero.md`. The guide calls this the one component that is not optional. It states each source, its last refresh and the window it covers.

**Does it include a floor schematic?** The caption under that drawing of the plant floor carries *"State as of the last export, [timestamp]. Not live."* and *"Positions are approximate."*, together with the density mode and the active OEE cutoffs.